**`/btw`, subagents and forks in Claude Code**

`/btw` asks a side question that sees your full Claude Code conversation, or the subagent transcript you have open, but has no tools. A subagent differs on both counts: it has tools and starts from the prompt it receives. A fork starts from a copy of the current conversation. Use `/btw` to ask about what Claude already knows from the session, and use a subagent to go find out something new.